`status: regeneration_failed` is how the design-space-explore skill in Anthropic's Claude for Manufacturing plugin records a CAD variant that did not rebuild. It comes with a specific `status_detail` naming which feature failed and why, where the tool reports it. The skill's example reads: "Rib fillets self-intersect at 5.0mm wall thickness with 4 ribs; feature Fillet3 failed to rebuild." A vague detail such as "failed to regenerate" is barely better than omitting the row. The feature and reason let someone judge whether the design truly doesn't work at that extreme or the failure is an artifact of how the model was built.